Marketers who want to analyze brand performance, execute strategy across key channels, and stay ahead of competition are the audience for a platform and set of agents listed in the Claude Marketplace. Its vendor says Claude powers the offering and the vendor's own team of experts supports it. These claims come from AirOps, describing the AirOps AI Marketing Platform.